**Questions administrators ask about Vertex settings in Claude Desktop on 3P**

*Where does a Private Service Connect endpoint go?*
In `inferenceVertexBaseUrl`, a string key present since 1.2581.0. It is meant for organizations that use such an endpoint.

*Our bootstrap server (the server that returns configuration to the app) sends that URL. Why isn't it applied?*
Two labels on the key can explain it. It is origin-pinned, so Claude Desktop drops a bootstrap-delivered URL whose origin differs from that of `bootstrapUrl`, unless `bootstrapOidc` is set. It is also consent required, so the value waits for the user's approval unless machine-scoped device management set the server's address. `trustBootstrapDelivery` overrides that approval default. Neither restriction touches a value from an MDM profile, the local configuration file or the Enterprise Admin Console.

*Do other Vertex keys need the same approval?*
Yes. `inferenceVertexOAuthClientId`, `inferenceVertexWorkforceAudience`, `inferenceVertexWorkforceUserProject` and `inferenceVertexWorkforceOidc` follow the same consent rule.

*Which Google OAuth scopes does Sign in with Google use?*
The default uses claude.api, or cloud-platform on Vertex AI. `inferenceVertexOAuthScopes` (string, since 1.2581.0) overrides the default with a space-separated list.

*Does the Google sign-in enabled by `inferenceVertexOAuthClientId` carry over to Code sessions over SSH?*
It does with Claude Models on Google Cloud and its default scopes. In two cases the token remains on the user's own computer: on Vertex AI, and when the scopes are wider. Each user must then run `gcloud auth application-default login --no-launch-browser` on every Linux or macOS host they connect to.